**How would Claude actually help with our month-end close? I'm new to this and can't picture what it takes in or what it hands back.**

In the workflow that Anthropic's guide "The AI investment firm" describes, the finance team first saves its month-end checklist as a skill. Claude then works through that checklist, drawing on the firm's books or shadow books and on extracts from the fund administrator. It prepares six kinds of output: accruals, roll-forwards, allocations, draft journal entries, variance commentary, and the close report. All of these go to the finance team for review, which is why the guide frames the use case as preparing the close for review.